A computer science lecturer is preparing a class on teams of AI agents. A student has already raised the obvious objection: why would many agents be more right than one, and who reads all their output?

Anthropic's description of dynamic workflows in Claude Code gives her material. When a workflow starts, Claude plans dynamically from the prompt, breaks the work into subtasks, and fans it out across subagents running in parallel. Results are checked before they are folded in, so the user comes back to a single, coordinated answer. The checking is adversarial: agents address the problem from independent angles, other agents try to refute what they found, and the run keeps iterating until the answers converge. Anthropic says this is how a workflow reaches results that a single pass can't.